A ski resort's guest chat begins on `claude-haiku-5-5` for lift-ticket questions. When a guest starts planning a week of lessons, the developer wants `claude-sonnet-5-6` to take over. The backend uploads only new messages each turn, using the Claude API's message threads (beta), which hold a conversation on the server briefly.

A continue request can't make that switch. `model` is fixed for the life of a thread, and `system` and `tools` are accepted only at creation. Changing any fixed or create-only field means opening another thread with the full history and the new values:

```python
upgraded = client.beta.messages.create(
    model="claude-sonnet-5-6",
    max_tokens=1024,
    system=system_prompt,
    messages=full_history,
    thread={"type": "create"},
    betas=["message-threads-2026-08-12"],
)
```

Later turns continue from `upgraded.id`. If the change touches `system` or `tools` on a model with preserved thinking, omit the old `thinking` and `redacted_thinking` blocks from `full_history`.